# Worked Example: What a Newly Approved MCP Group Can Expect from the Infrastructure WG

Suppose that a new Interest Group in the Model Context Protocol (MCP) project has been approved and needs a place to work. The MCP Infrastructure Working Group (Infrastructure WG) builds and maintains the project's shared infrastructure and automation, and it aims to make routine administration self-service for maintainers and contributors. The new group's needs map onto its scope as follows.

**A repository and a team.** Group setup covers repositories, permissions, email, meetings and other resources for approved MCP groups, so the approval matters here. The underlying GitHub administration is also in scope: creating and configuring repositories, managing teams and access, and automating common administrative tasks.

**A mailing list and a recurring call.** The meetings and communication area includes Google Workspace accounts, aliases, mailing lists, calendars, scheduling, agendas and notifications.

**Announcements in chat.** Discord integrations and MCP bridges for important project events belong to that same area.

**A roadmap.** This item stays with the new group. For Working Groups and Interest Groups, the Infrastructure WG supplies tools for group setup, membership, communication and infrastructure, while each group keeps responsibility for its own work and services.

A similar split applies if the request comes from an SDK team. The SDK WG and SDK maintainers receive shared tools for repository setup, access, CI and publishing, and the SDK maintainers remain responsible for their SDKs and releases.